**Troubleshooting: per-team token totals add up to more than the organization used**

*Applies to:* Get Token Usage By Dimension (`GET /v1/organizations/analytics/usage`) in the Claude API. The endpoint is in beta, needs an API key with the `read:analytics` scope or an Admin API key, and returns a 400 error to organizations with HIPAA readiness enabled.

*Symptom:* You group by RBAC group (team), add up `usage.total_tokens` over the rows, and get more than the organization consumed.

```bash
curl -G https://api.anthropic.com/v1/organizations/analytics/usage \
    -H 'anthropic-version: 2026-10-21' \
    -H 'anthropic-beta: analytics-usage-cost-2026-08-24' \
    -H "Authorization: Bearer $ANTHROPIC_API_KEY" \
    -d 'starting_at=2026-09-01T00:00:00Z' \
    -d 'group_by[]=rbac_group_id'
```

*Cause:* This dimension uses any-membership semantics. A user who belongs to several groups contributes their full usage to every one of those groups' rows. Someone with 1,000 tokens and two teams puts 1,000 in each row, so the named-group rows overlap.

*Fix:* Run the same query without `group_by[]` to get the true organization total.

*Related checks:*

- One row has a null `group.rbac_group_id`. It is the single unassigned row, holding users who were in no group on that UTC day.
- If `rbac_group_id` is empty on every row, confirm that it is in `group_by[]`, because the field is populated only then.
- To inspect one team, copy its tagged `rbac_group_...` ID into the `rbac_group_ids[]` filter. The activity resources spell the ID the same way, so a team has one ID across resources.
- `total_tokens` counts all token types and is what the default `order_by` sorts on. To see which type is large, read the other `usage` fields: `uncached_input_tokens`, `cache_creation`, `cache_read_input_tokens` and `output_tokens`. The object also carries `requests` and `server_tool_use.web_search_requests`.